Kofi, an operations analyst, is building a timeline of when reference material was added to his department's Claude projects. He has been telling documents apart by filename and guessing dates from chat messages, and the results are hard to trust.

The Compliance API's Get project document content endpoint, `GET /v1/compliance/apps/projects/documents/{document_id}`, returns two fields suited to the job. The `id` field is the project document's identifier in tagged ID form, for example `claude_proj_doc_01Qr8StUvWxYzAbCdEfGhJjK`. The `created_at` field is the moment the document was created, given as a string in date-time format, for example `2025-03-12T18:22:41.123456Z`.

Kofi fetches each document, keys his rows on `id`, parses `created_at` as a timestamp, and sorts by it to put the documents in order of creation.